**Permitting a gateway or custom address in a managed provider list**

A computer whose Claude Code managed settings list permitted providers must be aligned with the Enterprise Admin Console connection, starting with adding the console's provider. Gateways need their address repeated locally: put the **Gateway base URL** in `ANTHROPIC_BASE_URL` under the managed `env`, keeping the host lower-case and leaving off any trailing slash. A cloud base URL other than the provider's own service address is likewise copied exactly into the managed `env`, such as into `ANTHROPIC_BEDROCK_BASE_URL`. In both cases, `customEndpoint` goes into the list, which is named `allowedProviders`.